**Q: I always thought one thorough CLAUDE.md at the root was the best setup for Claude Code. Ours now covers every subsystem. Is that a problem?**

In a large codebase it tends to be. A single root CLAUDE.md usually goes one of two ways. Either it grows to cover every subsystem's conventions, which spends context on instructions unrelated to the current task, or it stays too generic to be useful.

Split it into per-directory CLAUDE.md files. The root file sets repository-wide rules, and each subdirectory adds its own. Claude Code then loads the shared rules plus only the conventions for the code being worked on: files from your working directory and its parents load at launch, and subdirectory files load on demand.